**Q: What steps does the `ai-governance-legal` plugin go through when it writes an AI impact assessment?**

In the AI Governance Plugin from Anthropic's claude-for-legal repository, `/ai-governance-legal:aia-generation [use case]` runs an AI impact assessment (AIA) in your team's house style. A sample invocation:

```
/ai-governance-legal:aia-generation "AI-powered resume screening for HR"
```

The work proceeds in four stages. It opens with intake questions, then produces the impact assessment in your house format, then runs a policy consistency check, and ends with mitigation conditions. The house style comes from the practice profile that the plugin learns from your seed documents during setup. The finished assessment is a draft for attorney review, not a legal conclusion.